Turquoise, the plugin that connects Claude to Turquoise Health's healthcare pricing data, is described in its Claude Marketplace listing as useful for four purposes. These are benchmarking reimbursement rates, sizing markets, understanding what a payer pays in a given geography, and comparing rates across providers and plans. The four uses are the listing's own claims about where the plugin helps.